**I always assumed OAuth desktop apps need a fixed redirect port registered. Do I have to set one for our Entra-backed MCP server in Claude Desktop on 3P?**

Not for Entra. Entra accepts any port on the redirect, so the entry in `managedMcpServers` needs no port setting.

The key in question is `oauth.callbackPort`, an integer that sits among the Bring your own client OAuth settings. Set it only when your identity provider requires an exact-match redirect port. For a provider that does demand an exact match, put the port from the registered redirect URI there. For all other providers, leave `oauth.callbackPort` out.